Comments and CI failures can arrive after an automation has first run on a pull request. To handle such follow-ups, Claude keeps passing a PR's updates into the single session that was opened for it, at a ratio of one session to one PR. That is how GitHub routines work in Claude Code, the event-triggered type among the routines Anthropic launched in research preview on April 14, 2026.